Enabling server-side fallback, the Claude Platform beta feature that retries refusals on another model in the same API call, does not guarantee an answer. A streamed request can end with no model having answered, and any text received up to that point should be thrown away. An application recognizes this outcome by checking the stop reason in the `message_delta` event, where the value is `refusal`.